`anthropic-workspace-id` is a header that callers of the beta Safety Cases API on Claude Platform on AWS can leave out. The choice of region is equally open: the base URL of any region will do, since each one returns the Safety Cases of every region. The caller authenticates with AWS credentials and still sends the `anthropic-version` header on each request.